**Core Maintainer inactivity rule (SEP-2148)**

The Core Maintainer inactivity rule in SEP-2148, the MCP Contributor Ladder created on 2026-01-15 and now Final, applies after 6 months with no participation in governance or technical decisions. At that point a Core Maintainer of the Model Context Protocol (MCP) may be moved to emeritus status, the status for inactive role holders, following review by Lead Maintainers. Because of the trust and visibility attached to the role, Core Maintainers are expected to communicate reduced availability proactively.